**Q: I just got off the phone with a client who was upset, and we each promised to do something by next week. Beyond who and when, does an entry in the legal-clinic plugin's comms log have room for all that?**

It does. An entry made with `/client-comms-log --add` in Anthropic's legal-clinic plugin includes a summary of 2-4 sentences covering what happened and what was substantive. Action items run in both directions: what the student owes the client, with a deadline, and what the client owes the student, with expected timing. A follow-up due date is added if one applies. The notes field takes anything that matters but doesn't fit elsewhere, such as the language used, the emotional tone or a family dynamic observed, so the client's being upset belongs there.